**Q: Python does `anthropic[bedrock]`. What's the equivalent install for our Node and .NET projects?**

In those two SDKs, support for Claude in Amazon Bedrock (the `bedrock-mantle` endpoint) ships as a package of its own. TypeScript gets it from npm, and the package exports `AnthropicBedrockMantle`:

```bash
npm install @anthropic-ai/bedrock-sdk
```

```typescript
import { AnthropicBedrockMantle } from "@anthropic-ai/bedrock-sdk";
```

C# adds `Anthropic.Bedrock` with the `dotnet` command, and the source file then takes two `using` directives:

```bash
dotnet add package Anthropic.Bedrock
```

```csharp
using Anthropic.Bedrock;
using Anthropic.Models.Messages;
```

With those lines in place, the C# client type to construct is `AnthropicBedrockMantleClient`. The TypeScript class has no `Client` suffix, so don't copy one name into the other project.